**When to connect audio in a Zoom Video SDK Windows session**

Audio in a Zoom Video SDK for Windows app is started in a callback rather than as part of the join itself, if the app follows the Zoom plugin's `video-sdk/windows` skill. The skill places the `startAudio()` call in the `onSessionJoin` callback. For that to be the point where audio starts, the audio connection is switched off while joining, through this setting:

```cpp
audioOption.connect = false;
```